A fall on one test case, visible on a results page, is not allowed to shape the next round's change to a Claude app in an eval hillclimb. More broadly, nothing the page shows about a test case feeds the next change, and the session proposing changes is kept from seeing the content of those cases. These limits make up the rule of keeping the held-out set, also called the test split, held out.